**Decision guide: what to leave out when re-sending a beta Messages API request**

Two fields in a response from `POST /v1/messages` (beta) affect what a follow-up request may contain.

**Case A: the response has items in `incomplete_content`.** This array holds the block omitted from `content` because the response stopped before the block was finished. Never copy an item into a request, whichever of the five types it has:

- `incomplete_text`, with `text` and `citations`
- `incomplete_thinking`, with `thinking`
- `incomplete_tool_use` and `incomplete_server_tool_use`, with `name`, `tool_use_id` and `partial_json`
- `incomplete_mcp_tool_use`, with those three plus `server_name`

The `partial_json` string holds the tool input written so far and may be empty or invalid JSON. An empty array does not prove that every block finished, because `[]` also covers a block that is not shown. In streaming, `message_start` carries `[]`, and the client assembles the list from the block that closes with `incomplete: true`.

**Case B: a `fallback_credit_token` was not redeemed.** A redeemed token bills the retry as if the conversation had been on the retry model throughout. When `usage.fallback_credit.status` is `not_applied`, read `reason`.

- If it is `variant_fields_present`, `remove_to_redeem` is present with at least one name and is never null. Remove those fields and retry. The names come only from your own request and are given only after the sealed variant hash matched.
- For any other reason, `remove_to_redeem` is absent.

Timing matters in Case B. A corrected re-send can redeem the credit only inside the token's five-minute window. A best-effort retry that was already served stays billed at normal price, with no retroactive redemption.